The return forms at a camping gear rental shop have a comment box but no form number. The developer has the comments in a plain Python list and wants each of Claude's ratings to be traceable to its comment after a bulk job.

Each request in the Message Batches API, which processes Messages API requests asynchronously, carries a `custom_id` that comes back on its result. With the Anthropic Python SDK, the list position from `enumerate()` makes a ready label: inside `for i, text in enumerate(items_to_classify)`, each `Request` gets `custom_id=f"classify-{i}"`. After the batch ends, the outputs go into a dictionary under those labels:

```python
results = {}
for result in client.messages.batches.results(batch.id):
    if result.result.type == "succeeded":
        msg = result.result.message
        results[result.custom_id] = next((b.text for b in msg.content if b.type == "text"), "")

for custom_id, classification in sorted(results.items()):
    print(f"{custom_id}: {classification}")
```

The rating stored under `classify-0` belongs to the first comment in the list.